PR Steward, the agent that works on open GitHub pull requests in cloud sessions, acts on GitHub with its GitHub App's token. In an Anthropic-hosted environment, that token is kept outside the session's sandbox. By default, the `gh` and `git` requests that the session makes are routed through Anthropic's service, and the service adds the token to them.